`last_revoked_at` gives the time that a `disconnected` profile's last connection ended, in the `GET /v1/user_profiles/{id}` response for a Claude Platform OAuth app (beta). A connection is the record tying a customer's Claude organization to a user profile. The same response carries `oauth_connections.data` for any status. That list holds the profile's connections to your app, up to 100, and `truncated` is set when it might be incomplete.